`IMeetingBOController` and `IMeetingAICompanionController` are two cross-platform Zoom Meeting SDK controllers that the Zoom plugin's singleton hierarchy guide marks as having Level 3 helpers, objects one step deeper that serve specialized sub-features. The first manages breakout rooms (BO) and is returned by `GetMeetingBOController()`. The second covers AI Companion features and is returned by `GetMeetingAICompanionController()`. For breakout rooms, the step down to Level 3 looks like this:

```cpp
IMeetingBOController* boCtrl = meetingService->GetMeetingBOController();
IBOCreator* creator = boCtrl->GetBOCreatorHelper();
```